**Exporting Claude Office add-in data on Windows and macOS**

To save a user's Claude Office add-in data to a folder, name that folder with `-Out` on Windows:

```powershell
.\scripts\export-addin-data.ps1 -Out "$env:USERPROFILE\claude-export"
```

On macOS the option is `--out`, and the call is wrapped with `umask 077`:

```bash
(umask 077; ./scripts/export-addin-data.sh --out ~/claude-export)
```

The resulting folder holds credentials and tokens and counts as a secret. For a listing only, run `.\scripts\export-addin-data.ps1` or `./scripts/export-addin-data.sh` without arguments. Both scripts come with Anthropic's `claude-for-msft-365-install` plugin.